# Design review: an EFS rollout plan

A team submitted a plan for adopting Enterprise Frontier Safeguards (EFS), the beta Zero Data Retention (ZDR) offering for eligible organizations on Claude's most capable models. The reviewer marked five statements.

**"EFS covers everything we do in the workspace."** Too broad. Coverage is for Messages API requests in an EFS-configured workspace, for any model. Feature-owned data falls outside it, even inside a Messages API request. List any code execution containers, Files API uploads, Batch API results or Claude Managed Agents sessions as not covered.

**"Our BAA extends to EFS."** Remove this. EFS isn't a HIPAA-eligible service, and a Business Associate Agreement (BAA) doesn't cover it. Protected health information (PHI) must not be sent to a workspace that uses EFS.

**"Anthropic's reviewers will handle flagged cases."** They won't. Anthropic's automated safety monitoring finds the flagged cases, called Safety Cases, but Anthropic Human Review is always off with EFS. The plan has to name people in our organization who will review them.

**"We must use Anthropic's encryption key."** An Anthropic-managed key is permitted, but our own key is the recommended option on EFS. The default Anthropic managed option also allows either kind of key, so the key is not what distinguishes the two.

**"Add a line item for EFS fees and retest rate limits."** There is no EFS fee from Anthropic. EFS leaves rate limits, API pricing and model behavior unchanged. Replace the line item with our cloud provider's storage bill, which includes reads, writes and data egress.